**Which model handles the next turn after a refusal retry?**

*Question:* In my chat app, `claude-haiku-5-5` refused a message and my own retry code got an answer from `claude-sonnet-5-5`. I was planning to switch back to Haiku for the user's next message. Is that right?

**Answer:** No, keep the conversation on the model that answered. Once your manual retry on the Claude API succeeds, take the model name from `response.model`, save it with the conversation, and pass it as `model` on later turns. In Python:

```python
conversation_model = response.model
```

In your example the stored value is `claude-sonnet-5-5`, so the follow-up messages in that conversation go to Claude Sonnet 5.5 instead of starting again from the top of your model list.